**Q: My Word-editing Agent Skill patches the XML, packs the file, and then I check whether it opens. Is that the right order?**

Move the check ahead of the packing step. In an Agent Skill with scripts, validation should run immediately after the edit, and the rebuild should wait until it passes. When the validator fails, Claude reads the error message carefully, repairs the XML, and runs the validator again. Testing the finished document still happens, as the last step. Ordering it this way catches errors early.

```markdown
1. Edit `word/document.xml`
2. Validate right away: `python ooxml/scripts/validate.py unpacked_dir/`
3. On failure: review the error, fix the XML, validate again
4. Continue only when validation passes
5. Rebuild: `python ooxml/scripts/pack.py unpacked_dir/ output.docx`
6. Test the output document
```